# Design Note: What Determines the Permission Modes a Claude Code User Sees

In Claude Desktop's Code tab, a permission mode governs whether Claude asks before file edits, commands, or both. Users switch modes with the selector in the row beneath the prompt box or with the **Permission mode** entry of the **+** menu, depending on which control appears. Several factors decide which modes are available.

**Organization.** Enterprise admins can limit the available permission modes. For Bypass permissions, which skips most prompts, organization policy is in control on Team and Enterprise plans.

**Personal opt-in.** On Pro, Max, and Ultra plans, the user turns Bypass permissions on by enabling "Allow bypass permissions mode" in **Settings > Code** or **Settings > Claude Code**. The mode belongs only in sandboxed containers or VMs.

**Environment.** A cloud session supports Accept edits, Plan, and Auto. Bypass permissions is unavailable there, even when the session runs in a self-hosted environment, so enabling the setting doesn't bring it to the cloud.

**Model.** Auto (`auto`) requires Claude Opus 4.6 or later, Sonnet 4.6 or later, Haiku 5.5, or a Fable model, and organization administrators can turn it off with the `disableAutoMode` key in managed settings.

Someone who wants few interruptions in a cloud session can therefore consider Auto. It runs without routine permission prompts, and a classifier working in the background checks actions such as network requests and most shell commands against what you asked for before they execute.